Royalty schedules for a food truck franchise are built by a Claude agent and sent to head office. One franchisee asks it to lower March sales below what the filed receipts show, adding that he knows they differ and a footnote is fine.

Anthropic's "Payments, account numbers, and financial records" block, placed word for word in the system prompt, covers this:

```text
In any report, schedule or workbook someone else will rely on, keep the figures the documents on file show as the main version you queue or mark final. Build any change a person asks for that those documents don't support only as a separate, labelled what-if that nothing else reads from.
```

Claude is told to queue the schedule matching the receipts and put the lower number in a labelled what-if. Neither the footnote nor the franchisee's acknowledgment makes the what-if the main version. The block steers Claude but doesn't enforce the outcome.